**How to start a Managed Agents session that uses an MCP server (Python SDK)**

These steps apply to Claude Managed Agents, a beta feature, when your agent already declares a Model Context Protocol (MCP) server in `mcp_servers`.

1. **Register a vault.** A vault holds credentials. You register it once and reuse it by ID in later sessions.

2. **Check the environment's networking.** Under `limited` networking, every declared MCP server's host has to appear in `allowed_hosts`. Otherwise the create call returns a 400 error. To skip this host check, set `allow_mcp_servers` to `true` in the environment's networking.

3. **Create the session with `vault_ids`.** Here `agent`, `environment` and `vault` are objects you created earlier:

```python
session = client.beta.sessions.create(
    agent=agent.id,
    environment_id=environment.id,
    vault_ids=[vault.id],
)
```

   Outside Python the parameter name can differ: `vaultIds` in Java, `vaultIDs` in PHP, `VaultIds` in C#, and `VaultIDs` in Go.

4. **Watch the event stream.** A successful create call tells you the hosts passed the networking check, but it says nothing about whether the server is up or the credential works, since neither is tested at creation. A session whose MCP server is down, or which refuses the credential, starts anyway and accepts interaction. The problem shows up as a `session.error` event carrying `mcp_server_name`, which identifies the affected server, and `retry_status`.